Leftover Claude API settings in an environment neither redirect nor authenticate the SDK clients (beta) for Claude Models on Google Cloud (Anthropic managed). Whatever key, token or URL they hold, the clients skip them and use a Google access token. The variables in question are `ANTHROPIC_API_KEY`, `ANTHROPIC_AUTH_TOKEN` and `ANTHROPIC_BASE_URL`. The `ant` CLI behaves differently for the first two: there, a set `ANTHROPIC_API_KEY` or `ANTHROPIC_AUTH_TOKEN` outranks the Google Cloud settings and has to be unset.